Context degradation, the loss of answer quality as context grows, shows up clearly with pasted documents. If a user pastes a 20-page document into a prompt and asks about something on page 11, a large language model is more likely to miss it than something on page 1 or page 20. Page 11 sits in the middle, while the first and last pages sit near the edges that receive more weight. This has real implications for how context is structured when prompting Claude.